**Which models work with fallback credit?**

*Need the exact IDs.*

Ten Claude models support fallback credit, a beta feature (header `fallback-credit-2026-07-01`) in which a refused request can return a token that a retry redeems. Grouped by family, the IDs are:

- Fable: `claude-fable-5-2`, `claude-fable-5-1`, `claude-fable-5`
- Mythos: `claude-mythos-5-2`, `claude-mythos-5-1`
- Opus: `claude-opus-5-6`, `claude-opus-5-5`, `claude-opus-5`
- Sonnet: `claude-sonnet-5-6`, `claude-sonnet-5-5`

One caution applies when you pick the model for the retry: it must also be a permitted fallback model for that particular refusal, or the API rejects the token.